`drop_block_probe.py`, the script that replays captured Claude API conversations against the preserved-thinking check, warns when a conversation's maximum replayed-thinking count is zero. The check only examines thinking blocks sent back in later requests. A test slice (the sample of conversations replayed) that never sends one back scores perfectly and proves nothing about the application. Look at that count before any other result, on every run.